The lead-finder skill in Anthropic's Small Business plugin lists six general places to look for look-alike companies when researching on the web without Apollo. They are industry association member directories, state and county business registries and license lookups, chamber of commerce member lists, review platforms filtered by category and geography, LinkedIn company search, and local news covering expansions, openings, and awards. Of these, the skill calls association member directories "usually the single best source."